# Worked example: a third-party Claude Desktop rollout on v4.29.0

An administrator runs a third-party (3P) deployment of Claude Desktop with a model gateway, Microsoft Entra ID sign-in, and the Microsoft 365 and GitHub connectors. The fleet is moving to v4.29.0 (2026-10-27).

**The gateway alias.** The gateway's Model ID is one that Claude Desktop can't identify. She adds `behavesAs`, new in this release, to the `inferenceModels` entry and names the Claude model behind the alias, which gives the ID that model's effort levels and limits. She tells developers that `modelPicker` in their own Claude Code settings will be ignored, since one entry with `behavesAs` is enough to cause that.

**The sign-in error.** A remote connector fails with AADSTS9010010 because Entra ID rejects the OAuth `resource` parameter. The release added `oauth.omitResource` to remote `managedMcpServers` entries for this case. Before using it she confirms `oauth.clientId`, an API `oauth.scope` and exactly one sign-in server; otherwise the server would not load.

**Microsoft 365.** The connector changed to store each saved sign-in per `tenantId`, `clientId`, `azureCloud` and `continuousAccessEvaluation`. She announces one repeat sign-in for connected users. Her Windows PCs have `microsoftAuthDefaultAccount` set to `enabled`, so those users will get the account picker from then on.

**GitHub.** The built-in connector was updated to github-mcp-server v2.0.2. She notes that `update_issue_comment` asks before every call by default. So do `create_repository_ruleset`, `custom_properties_write` and `assign_copilot_to_issue_with_intent`, though their toolsets are off by default.